Managed Agents can use the Files API on all models on the Claude API, Claude Platform on AWS, and Claude Models on Google Cloud (Anthropic managed). The Files API stores uploads and gives each one a `file_id`. In Managed Agents, an uploaded file is either mounted in the session's sandbox as a read-only session resource under `/mnt/session/uploads`, or referred to by its `file_id` in an `image` or `document` block of a `user.message` event. All three platforms list this pairing as Available.